Telling the two models apart in a request that uses the Claude API's beta advisor tool comes down to nesting. The model ID written inside the tool definition identifies the higher-intelligence model that offers planning guidance, known as the advisor. The model ID written at the request's top level identifies the faster, lower-cost model that generates most tokens, known as the executor. In the partial request below, `claude-opus-4-8` advises and `claude-sonnet-5` executes; both are set through a field named `model`.

```json
{
  "model": "claude-sonnet-5",
  "tools": [
    {"type": "advisor_20260301", "name": "advisor", "model": "claude-opus-4-8"}
  ]
}
```